Amara runs onboarding for a document-translation platform whose sign-ups this week include a freelance interpreter, a shipping company, a food bank and a city council. She needs a consistent way to record what sort of customer each one is when they are registered with Anthropic.

The Claude API registers a platform's end customers as user profiles, and `UserProfileExternalUserEntityType` says what kind of entity a profile represents. It has four values: `individual`, `business`, `non_profit` and `government`. The value is given as the platform states it, so the classification comes from Amara's company.

For this week's sign-ups she would choose `individual` for the interpreter, `business` for the shipping company, `non_profit` for the food bank and `government` for the council. The strings are lowercase, and `non_profit` is written with an underscore.